Rosa delivers parcels by bicycle and likes to ask Claude questions out loud between stops. At home in her kitchen the conversation flows well, but at a crowded market Claude seems to pick up the vendors around her. The cause lies in how Claude's voice mode listens. Its default setting, hands-free mode, listens continuously and replies when it hears a natural pause, and it works best when Claude can detect only one voice. A quiet space is the right place to start a hands-free conversation. For the market, Rosa should switch to push-to-talk mode, in which she holds a button while she speaks and releases it when she is done. That gives her control over when Claude listens, which makes it more reliable on busy streets, in crowded rooms, or near other people talking.